A freelance developer named Tomás has inherited a client's Zoom integration with an empty settings file. He has access to the client's Zoom account but doesn't know which two values the app cannot run without, or where to copy them from.

The REST API environment variables reference in the Zoom plugin, part of Anthropic's knowledge-work-plugins repository, marks two keys as required without any condition. `ZOOM_CLIENT_ID` is the OAuth app identity for API access, and `ZOOM_CLIENT_SECRET` is the OAuth app secret. Both are in the same place: Zoom Marketplace -> OAuth app -> App Credentials.

Tomás opens the client's OAuth app in Zoom Marketplace, goes to App Credentials, and puts both values in the `.env` file. The other three standard keys depend on the OAuth mode in use and on whether the app receives events.